**I saw the eSafety Commissioner mentioned on a Claude help page. Is that Anthropic's own safety team?**

No, the eSafety Commissioner is the Australian Government's independent online safety regulator. Its role has two sides: helping to safeguard Australians who are at risk of online harms, and promoting online experiences that are safer and more positive. Anthropic describes the Commissioner's role and functions in the Claude Help Center article "Report a Concern: Australian DIS Standard compliance", which covers Australia's Digital Industry Standard. That article also links to the Commissioner's website for anyone who wants further information about the regulator.